Moving an application from one active Claude model to another, for instance from Claude Sonnet 5.6 to Claude Opus 5.6, does not take away the ability to reuse a previously processed prompt prefix. All active Claude models can do so, whether the request carries a single top-level `cache_control` field or marks chosen content blocks with it. The first form is called automatic caching and the second explicit cache breakpoints, and together they make up prompt caching.